**Q: In the Hardware Buddy heartbeat, I figure `tokens_today` drops back to zero whenever I restart the Claude desktop app. Do I need to save a daily count on the device myself?**

No, `tokens_today` survives a restart. The heartbeat snapshot, the JSON state message in the Hardware Buddy BLE Protocol, has two counters, and both measure output tokens. `tokens` is the cumulative count since the Claude desktop app started. `tokens_today` counts from local midnight, is persisted across restarts, and resets at local midnight, so it works as a daily counter. In an example snapshot the two fields read:

```json
{ "tokens": 184502, "tokens_today": 31200 }
```